**Q: I'm running Claude Fable 5.2 as a coding agent and want to cap each turn at about 16k output tokens to save money. Any downside?**

A large one, judging by Anthropic's internal measurement on repository tasks. Claude Fable 5.2 ran at `high` effort, which is its default on the Messages API, in a plain agent loop where a turn reaching the output cap ended the attempt. At 16,384 tokens it solved only about a fifth of the tasks: two runs scored 19.5% and 21.1%. Raising the cap to 64,000 tokens brought the rate to 77.4%, and 128,000 tokens gave 78.2%. Those two larger caps were single runs, with 133 tasks scored per cap. Nearly all of the gain came from the step between 16,384 and 64,000.